Scientific data is sometimes too big to fit in a model's context, which raises the question of how the payload should be referred to and handed to a tool over the Model Context Protocol (MCP). Similar questions apply to conveying arrays, tensors and tabular data. The community discusses them under the heading "Arrays and numerical datasets", which the charter of the MCP Scientific Computing Interest Group places in scope.